**Can you show me a complete Terraform example of an Anthropic environment that restricts network access but still installs Python libraries?**

The Anthropic Terraform provider's documentation for `anthropic_beta_environment` gives this example:

```terraform
resource "anthropic_beta_environment" "example_beta_environment" {
  name = "python-data-analysis"
  config = {
    cloud = {
      networking = {
        limited = {
          allow_package_managers = true
          allowed_hosts          = ["api.example.com"]
        }
      }
      packages = { pip = ["pandas", "numpy"] }
    }
  }
  description = "Python environment with data-analysis packages."
}
```

The name, host and packages are sample values. The pattern to copy is the pairing inside `cloud`: `packages` lists what to install, and `allow_package_managers = true` permits access to public package registries, which `packages` requires under `limited` networking. `allowed_hosts` names the domains the container can reach.